Investigating limit breaches, a use case in Anthropic's guide "The AI investment firm", splits the work between a program and Claude. The program checks the firm's positions against each risk limit and flags any breach or near-breach. Claude then takes each flag, identifies the trades that caused it, gives a first view of how serious it is, and drafts the escalation for the risk manager to review.